Halfway through installing a ski resort's lift-status assistant, an operations engineer needs the secret that lets the software in the resort's network dial out to Anthropic. The Claude Console page she has open doesn't display the value, and she wonders where to find it.

The secret is the tunnel token of an MCP tunnel, the research-preview Claude Platform feature that routes traffic to MCP servers in a private network. On the tunnel's detail page, she clicks the eye icon (**Show token**) next to **Token** to fetch it. The copy icon then copies it, and she pastes it into the secret store of the tunnel stack, the software she is deploying inside the network.

Each reveal is recorded in the organization's Compliance API activity log, and so is each rotation. This manual step is for deployments without programmatic access; with it, the stack fetches the token itself.